Managing workspaces, service accounts or federation rules with Terraform on the Claude API takes a credential at the level of the organization. These are organization resources in the beta `anthropics/anthropic` provider. A user who is an organization admin can obtain such a credential at a terminal, while for anyone else the sign-in does not work. The `ant` CLI command requests the `org:admin` scope under a profile called `admin`:

```bash
ant auth login --profile admin --scope org:admin --base-url https://api.anthropic.com
```